Listing five backup models for Claude Code gains nothing over listing three, because entries beyond three are ignored once duplicates have been removed. The backups are attempted in the sequence you wrote them. A switch is also temporary: it covers one turn, and the following message returns to the primary model for a fresh attempt. These rules define how fallback model chains work.